Microsoft Foundry, both Google Cloud offerings of Claude Models (Anthropic managed and Google managed), Claude Platform on AWS, Amazon Bedrock, Amazon Bedrock (bedrock-runtime) and the Claude API all provide the same token-spending control with stable status. On data handling, the control is ZDR eligible, where ZDR stands for zero data retention, although Covered Models are subject to restrictions. The control in question is the effort parameter, which determines how many tokens Claude spends when it responds.